Welded brackets are cracking at a trailer maker, and the night supervisor is being blamed. A process engineer suspects the steel instead, and she wants to know what pattern in the failure records would point at the vendor.

Step 2 of the `supplier-escape-to-alternate-source` chain in the Claude for Manufacturing plugin addresses this question. There the `root-cause-capa` skill establishes root cause against the supplier rather than the process. The signal that points to a supplier is lot clustering. The test, in the skill's words, is: "do the failures group by material lot rather than by shift, operator or machine?" If her cracked brackets share a steel lot while spreading across shifts, welders and machines, the pattern points toward the supplier. The resulting determination then meets Gate 1, where it needs a human owner before it acts.